Five files make up everything the orchestrating session writes during a run: state.md, index.md, the copy of the problem, the fallback r3_verify.md and result-so-far.md. The last two may be built solely by copying or concatenating. Queries, finished or partial answers, summaries, ledger files, notes.md and proof.md are off limits for writing or editing. Any other `cp` or `mv`, such as for summary.md or the r3_verify.first renames, happens only when a step calls for it. These limits apply to `/math-proof:siege`, the multi-agent skill of the math-proof plugin for Claude Code.